**Keeping an allowed name away from metadata endpoints and loopback in srt**

Whoever controls the DNS for an allowed domain decides what it resolves to, including a cloud metadata service. Some such endpoints sit outside link-local ranges, so Anthropic Sandbox Runtime (srt) names them one by one: `100.100.100.200`, `168.63.129.16`, `192.0.0.192`, `fd00:ec2::/32`, `fd20:ce::254`, `fd00:c1::a9fe:a9fe`, `fd00:42::42`. Alongside them it refuses broadcast, multicast (`224.0.0.0/4`, `ff00::/8`), link-local (`169.254.0.0/16`, `fe80::/10`), unspecified (`0.0.0.0/8`, `::`) and loopback (`127.0.0.0/8`, `::1`) answers. All of these belong to the denied set of srt's resolved-address check.